A long list sits on Tomás's screen. The founder of a bike-parts marketplace has written down every recurring chore and decision he handles, and he cannot tell which ones to hand off.

In Anthropic's Founder's Playbook for building an AI-native startup, that list is the operational audit, and the next step for a Launch stage founder is to have Claude Cowork categorize it. The Launch stage follows the MVP stage and is about proving the business deserves to grow. The playbook names three categories: what can be automated entirely, what needs a human but not necessarily the founder, and what genuinely requires founder judgment.

The sorting matters because, according to the playbook, a founder who still holds every thread becomes a bottleneck at Launch. The stated goal is to free attention for founder-only decisions, not to remove the founder from the company.